**Filtering skill usage by sharing, name or person**

Capitalization does not matter when looking up a skill by name on `GET /v1/organizations/analytics/skills`, because the `skill_name` filter ignores case. Isolating one member requires the tagged id seen in responses (`user_...`), supplied through the `user_id` dimension. Selecting skills by how they are shared uses `organization`, `private` or `public`, the three values of `share_status`. All three are dimensions of the `filter[]` parameter on this Claude API endpoint, which needs a Claude Enterprise plan and a key with the `read:analytics` scope.

```http
GET /v1/organizations/analytics/skills?date=2026-03-02&filter[]=share_status:organization
```